Emeka leads analytics at a small furniture retailer and wants Claude to answer sales questions in Slack from the company's BigQuery data. He is weighing whether to set up token exchange with Google or to hand over a key.

Claude Tag offers both routes. The BigQuery connection is the stored-key alternative, and it covers one Google service only: BigQuery. A Google Cloud identity connection stores no service account key in Claude. Instead, Claude exchanges a short-lived identity token at a workload identity pool that Emeka's team creates, then calls the Google APIs whose hosts are under the connection's **Allowed hosts**.

If BigQuery is all he needs and a stored key is acceptable, the BigQuery connection fits. If Claude must also reach something like `storage.googleapis.com`, or no key should be stored, an Owner or an admin with full Claude Tag management permission connects an identity under **Cloud roles** on the **Federated agent access** page.